**Reference card: getter changes in Anthropic Java SDK v3, with the Go requirements**

Java SDK v3 is the release for Claude API version `2026-10-21`. Each getter below now returns an `Optional`. In v2 it returned the value itself, or `null` when there was none.

| Class | v3 getter | v2 name, if different |
| --- | --- | --- |
| `AnthropicBackend` | `apiKey()`, `authToken()` | same |
| `BedrockBackend` | `apiKey()`, `awsCredentialsProvider()` | same |
| `FoundryBackend` | `resource()` | `getResource()` |
| `McpResourceFile` | `filename()`, `mimeType()` | same |
| `CredentialSource` | `detail()` | same |
| `HttpRequest` | `body()` | same |
| `RequestOptions` | `responseValidation()` | `getResponseValidation()` |
| `RequestOptions` | `timeout()` | `getTimeout()` |
| `RequestOptions` | `followRedirects()` | `getFollowRedirects()` |
| `RequestOptions` | `fallbackState()` | `getFallbackState()` |
| `RequestOptions` | `openTelemetry()` | `getOpenTelemetry()` |

`apiKey()` on `AwsBackend` and on `BedrockMantleBackend` is missing from the table on purpose. Both returned an `Optional<String>` before v3, and `AnthropicBackend` now matches them.

The rewrite replaces a null comparison with `isPresent()`, and changes the name where the `get` prefix was dropped:

```java
// v2
String filename = file.filename();
if (filename != null) {}
String resource = backend.getResource();

// v3
Optional<String> filename = file.filename();
if (filename.isPresent()) {}
Optional<String> resource = backend.resource();
```

For services written in Go, the Anthropic Go SDK release for the same API version has two changes to check here. The toolchain must be Go 1.25 or later. The identifiers `vertex.DefaultVersion` and `bedrock.DefaultVersion` no longer exist, so any use of them has to come out of the code.